**How is adding a folder in Cowork any different from attaching files to a message like I always have?**

The difference is write access. When you pick a folder in Claude Cowork, you automatically authorize Claude to both read and write in it. Claude can open your files, edit them, create new ones, and organize what's there. Attaching files to a message gives Claude something to read, but a working folder also gives it a place to save results: finished work goes back into the same location. Keep in mind that no separate step grants this access; choosing the folder is the authorization. Local folders are available when you start the task from the Claude desktop app.